On Amazon Bedrock and Mantle, a Claude Code user's main model can be the same as the small fast model, just spelled differently. Requests for that main model have used the main AWS region since the December 3, 2026 release, version 2.1.335. That release stopped them from taking their region from `ANTHROPIC_SMALL_FAST_MODEL_AWS_REGION`.